Because the signature of `getDefaultRequestOptions` has no error to return, a call to `os.Exit` there after a failed credential step is not a review finding in the `ant` CLI. Three similar patterns are also accepted: `ant auth print-credentials` printing a credential value, `net/http` requests that reach the OAuth token endpoint through `config.NewTokenHTTPClient()`, and a command reading a flag that it declares itself, as `ant auth login` does with `--workspace-id`. All four are on the repository's own "Don't report these" list in REVIEW.md of anthropics/anthropic-cli.